**Plan warnings in Anthropic Terraform provider 0.4.0**

Anthropic Terraform provider 0.4.0 (2026-12-18) made plans warn about easy-to-miss changes. A warning appears when a change turns off the Compliance API, exports prompts and responses from all workspaces, may send prompts and responses to a new host, makes a telemetry destination cover every AWS Region, clears `enabled` on a Claude Tag channel or workspace, or leaves a scheduled deployment with no budget. Runs that passed before still pass.